The **Idle** badge in the browser console of a self-hosted Claude Managed Agents server can signal that the session needs something from you. It is shown while a tool call is waiting for your decision. Look at the session's page, which updates as the agent works, and find that tool call's card. The card presents two choices, **Approve** and **Deny**.